A cleared circuit breaker does not always mean that Inference hooks (Claude Enterprise) are inspecting again. One action removes the tripped state and still leaves your AI security server, the endpoint that issues allow or deny verdicts, uncontacted, because that action also switches **Enforce verdicts** off. It is turning **Allow for your organization** on again in the **Data and privacy** settings of claude.ai after it had been off. Re-enable **Enforce verdicts** when you are ready, since nothing is checked before then.